Not every Steering group in the Model Context Protocol (MCP) community was carried over when groups were sorted into Working Groups and Interest Groups. Streaming and Connection Lifetime were marked for retirement. Spec Compliance was too, because it had gone stale, although its idea was considered good and worth reviving if someone led a fresh Working Group. These retirements appeared in the suggested migration path of SEP-1302, created on 2025-08-05 and now in Final status.